To take back access to an artifact you made in a Claude chat and sent around with "Share & copy link" on a Team or Enterprise plan, start from the artifact itself. Its upper right corner has the "Share" button, which brings up the Artifact shared modal. For these chat-made artifacts, called legacy artifacts, the creator alone can take this step, and the button to click in that modal is "Unshare."